**Q: I remember `/design-sync` choking at around 1,000 files. Is that still the cap? Our library is huge.**

A stop at about 1,000 files can happen before Claude Code v2.1.334, and the remedy is to update. The limit for publishing a React design system to claude.ai as a Design System artifact is at most 4,080 published files and 256 MiB in total.

When estimating, count up to two files per component. On your first sync after a move from standalone Claude Design, add the moved files too. If the library doesn't fit, tell Claude which components to exclude, and commit the resulting change to `.design-sync/config.json`. Then start a new session and run `/design-sync` again.